`url`, in a `user_profile_action_url` response from the Claude API, holds the enrollment link that takes an end customer to Anthropic's Verification Portal to link their user profile:

```json
{
  "type": "user_profile_action_url",
  "url": "https://portal.anthropic.com/enroll?enrollment_token=...",
  "expires_at": "2026-03-15T11:00:00Z"
}
```

The layout of that value can change. Your code should deliver it to the end customer exactly as received, without parsing it, and should never construct a link of its own.